While tidying a monorepo, Amara moved `billing/tax.py` to `legacy/tax.py`. Her team's sign-off rules cover the `billing` folder and not `legacy`. Her pull request has no **Claude Approvals** check, only a comment from Claude saying that Approvals "did not run on this change".

Claude Approvals is the GitHub check that reports who still has to approve a pull request. When Claude leaves this comment, the next step is to do what the comment says. One cause matches Amara's change: a pull request that moves a file into or out of the paths that the policy's rules cover.

For that cause, the move goes into two pull requests. One adds the file under its new name, `legacy/tax.py`, and the other removes the old `billing/tax.py`. A move is only one cause of this comment, so the comment's own instructions decide the fix.